**Q: I moved from Sonnet 4.6 to a later model in Claude Code and the checklist disappeared from my terminal sessions. Bug or deliberate?**

Deliberate. On models later than Opus 4.7, Sonnet 4.6, and Haiku 4.5, Claude Code leaves the task-tracking tools (the four Task tools such as `TaskCreate`, or `TodoWrite`) off by default. There are two reasons. On those later models, Claude keeps track of multi-step work without a written checklist. The tools also have a cost, because their definitions and reminders take up context.

Background sessions and cloud sessions are the exception: they get the tools by default on any model. If you want the checklist back in your regular sessions, opt in, for example by exporting `CLAUDE_CODE_ENABLE_TODO_TOOLS=1` before you start Claude Code.